**Q: I've been sending messages to Claude through Claude Platform on AWS all morning and CloudTrail shows none of them. I can see my workspace changes, though. Is logging broken?**

Most likely it's working as configured. Workspace operations are Management events, which AWS CloudTrail logs by default. Inference calls are Data events, and CloudTrail records those only after you explicitly configure data event logging.

On Claude Platform on AWS, the Data event category includes inference, batch, file, skill, model, user profile, and usage and cost report operations. Claude Managed Agents operations are Data events too, apart from vaults and webhooks, which count as Management events.

To see your message requests, set up data event logging in CloudTrail within your AWS account. Doing so incurs additional CloudTrail charges.